The `claude-api` skill, which gives Claude reference material for the Claude API, ships bundled with Claude Code and requires no installation there. It activates automatically when you ask Claude to help build something with the Claude API, or when the project already imports an Anthropic SDK. To invoke it directly, type its command in Claude Code:

```text
/claude-api
```